The structured outputs beta gained support in the Anthropic C# SDK with version 10.0.1, which was released on 2025-11-18. At that point structured outputs was a beta feature of the Claude API. Version 12.0.0 (2025-12-10) listed the same beta support among its features, and version 12.3.0 (2026-01-29) later added support for Structured Outputs in the Messages API.